# Comparison: the two token lifetimes in Resumable Messages

How soon a client must act on a stopped Claude response depends on the kind of token that it holds. In the Resumable Messages beta, enabled with the header `resumption-2026-10-08`, a resuming request sends a token back to continue the turn.

| Property | Resumption token | `available_on_other_model` token |
|---|---|---|
| Expiry | 24 hours after the response that returned it | 5 minutes |
| Who can use it | The receiving organization and workspace | The receiving organization and workspace |
| Additional binding | | The platform |

On Amazon Bedrock, through `bedrock-mantle` or `bedrock-runtime`, the AWS account stands in for the organization and the workspace.

Consider a queue that picks up paused turns every 30 minutes. An ordinary resumption token issued at 09:00 on Monday remains usable until 09:00 on Tuesday, so the delay is harmless. An `available_on_other_model` token can be expired by the time the worker arrives. A worker running in a different workspace can't use either kind.

Size matters to that queue as well. A token has no fixed length: it grows along with the incomplete block, and it counts toward the request size limit. A column or header that caps length is the wrong place to keep it.

These rules matter only on models that support the feature. Those are `claude-opus-4-8`, `claude-haiku-5-5`, `claude-sonnet-5`, `claude-sonnet-5-5`, `claude-sonnet-5-6`, `claude-opus-5`, `claude-opus-5-5`, `claude-opus-5-6`, `claude-mythos-5`, `claude-fable-5`, `claude-mythos-5-1`, `claude-fable-5-1`, `claude-mythos-5-2` and `claude-fable-5-2`.